**Dropping a subagent whose task is no longer needed**

Plans change mid-session, and a subagent in Claude Managed Agents (beta) may still be `running` when you decide to retire its thread. A direct archive won't succeed on a running thread, so the Python SDK sequence has two calls, stop and then archive:

```python
client.beta.sessions.events.send(
    session.id,
    events=[{"type": "user.interrupt", "session_thread_id": thread.id}],
)
archived = client.beta.sessions.threads.archive(thread.id, session_id=session.id)
```

This doesn't apply to a workflow run's threads, which the server archives itself. For other child threads, the stopping step is a `user.interrupt` event carrying that thread's ID.